# Memo to procurement: please hold the cancellation

**Subject:** Claude Models on Google Cloud (Anthropic managed), end of subscription

We need you to delay both the subscription cancellation and the project deletion until engineering signs off. Our workspaces use Enterprise Frontier Safeguards (EFS, in beta) with customer-owned storage, so their Sealed Safety Data is kept in a bucket in our own Google Cloud account. Canceling does not disconnect a workspace from that bucket, and deleting the project does not either. There is a fixed sequence for ending use of the bucket. It has to be finished beforehand and followed in order, or we can lose data.

Here is what engineering is waiting on.

**Open Safety Cases.** Our reviewers answer a case by creating a response file in the bucket. Each workspace's open cases need a response, and then we wait for them to close. If we changed or removed the bucket sooner, Anthropic might not read our response file.

**Moving the workspaces.** In the Claude Console, every workspace comes off the bucket through its own **Data retention** page (https://platform.claude.com/data-controls/retention). We change **Sealed Safety Data storage**, check whether **Safety Case and Transcript storage** still shows the bucket, change that too if it does, and save. We then test until no new objects reach the bucket.

**Anthropic's confirmation.** The end of writes is not the end of Anthropic's need for access: it still reads what is stored and deletes what has expired. We will stop the pipeline that applies our Terraform setup file, because a `terraform apply` creates Anthropic's grants again. Then we talk to our Anthropic account team and wait. Only when they confirm that Anthropic has stopped using the bucket do we remove its grants.

We will tell you when that last step is done.